**New to this, sorry. Which proxy do the Microsoft 365 connector's requests use in Claude Desktop on 3P? It talks to more than one Microsoft host.**

The local Microsoft 365 connector uses the app proxy, resolved for the Microsoft Graph host when the app starts the connector. The app proxy is the one from the managed configuration key `egressProxyUrl` or `egressProxyPacUrl` if either is set, and otherwise the one from the OS proxy settings. Claude Desktop 20.24353.0 or later adds a per-host case: if you set `egressProxyPacUrl`, which points to a PAC (proxy auto-configuration) script, and the connector starts without a proxy, the connector follows the script for each host it contacts.